A museum's audio-guide team writes exhibit scripts with an OpenAI Python SDK program and wants to compare several Claude models side by side. The developer worries that only a few models can be reached this way and plans a separate client for the others.

One client covers them all. OpenAI SDK compatibility, the layer that lets an official OpenAI SDK call the Claude API, is available on every Claude model on the Claude API through the Messages API, and its status is stable. The comparison only varies the `model` value. The layer is primarily for testing; the native Claude API offers the full feature set.

```python
import os
from openai import OpenAI

client = OpenAI(
    api_key=os.environ.get("ANTHROPIC_API_KEY"),
    base_url="https://api.anthropic.com/v1/",
)

for name in ["claude-opus-5-6", "claude-sonnet-4-6"]:
    response = client.chat.completions.create(
        model=name,
        messages=[{"role": "user", "content": "Describe a Roman coin exhibit."}],
    )
    print(response.choices[0].message.content)
```